At a garden center, shoppers ask a chat assistant whether a plant is on the shelves. The Java class behind the lookup has a field named `code`, and the developer has been explaining that field in a long prompt because the class itself says nothing about it.

The Anthropic Java SDK derives a tool's JSON schema from the class passed to `addTool(Class<T>)` on the builder of the beta `MessageCreateParams`, and two annotations put explanations into that schema. `@JsonClassDescription` goes on the class and describes when and how to use the tool. `@JsonPropertyDescription` goes on a parameter and describes it in detail.

```java
import com.fasterxml.jackson.annotation.JsonClassDescription;
import com.fasterxml.jackson.annotation.JsonPropertyDescription;

@JsonClassDescription("Check shelf stock when a shopper asks if a plant is available")
static class CheckStock {

    @JsonPropertyDescription("The plant's catalog code, e.g. FERN-12")
    public String code;
}
```

After `.addTool(CheckStock.class)`, the tool's schema carries both descriptions.